**Identifying a tunnel certificate: `tcrt_` IDs and SHA-256 fingerprints**

An identifier that starts with `tcrt_` uniquely names a CA certificate attached to a tunnel. A second value describes the certificate's content: a lowercase hex SHA-256 fingerprint computed over its DER encoding. Both can be read, though not set, in a configuration that uses the Anthropic Terraform provider, where they appear as the `id` and `fingerprint` attributes of the `anthropic_beta_tunnel_certificate` resource.